Claude Tag connectors, the credentials that let Claude act in a team's tools, come with a recommended access level per category:

- Read: knowledge and docs, data warehouse, monitoring, go-to-market
- Read and write: code, issue tracking

Admins should grant read-only access for every category where read is the recommendation. Claude can never exceed what the key allows.